**Incident review (illustrative): a header filter, then a silent retry**

*System.* An internal proxy forwards Claude API requests from several teams to Claude Opus 5.6, a model with preserved thinking. On such models, the prefix check can return a 400 error when the system prompt, tools or messages before a thinking block have changed.

*First fault.* A release added a filter that deleted the `anthropic-beta` header while leaving request bodies alone. One team sent `thinking.block_binding` together with the `thinking-binding-controls-2026-08-01` beta. Their requests began getting 400 errors, which is what the API returns when the setting arrives and its beta header has been removed.

*Second fault.* While investigating, the on-call engineer added a handler for prefix-check 400 errors. It recovered on the caller's behalf and returned a normal response with no notice. Callers believed their conversations were sound, although their stored history still held the change that had caused the failure.

*Actions.*

1. The filter was deleted. The proxy now forwards `anthropic-beta` and `thinking.block_binding` exactly as each caller sent them.
2. Prefix-check 400 errors reach the caller again. In any case where the proxy does recover, it says so in what it returns.
3. Release testing now runs multi-turn conversations through the proxy with `prefix_mismatch_behavior` set to `"error"`. That value produces the error on every model with preserved thinking, so a rewrite that breaks the check shows up before it ships, whichever of those models the tests use.